A tester notices that after a proposed patch to the Anthropic SDK for PHP, a request body that contained an empty object is sent with an empty list in its place. The patch reads the JSON into PHP and writes it out again.

The cause is PHP's `json_decode()` with `associative` set to true. When JSON decoded that way is encoded again, an empty object comes back as `[]`. REVIEW.md in anthropics/anthropic-sdk-php therefore reports this pattern as Important wherever the JSON is encoded again, whether as a request body or as a response body that the SDK passes on. The fix it prescribes is to decode to `stdClass` instead. The rule is tied to re-encoding: it targets decoded JSON that goes back out, which is exactly what the tester's patch does.